**How long can slow-moving clients stay on the old arrangement?**

Several museums using an audio-guide script generator haven't answered requests to reconnect, and the product manager asks whether their payments will keep flowing in the meantime.

The museums pay for Claude usage from their own Claude organizations through Linked billing, a beta feature of Claude Platform OAuth, and they approved only the deprecated scope `org:billing_attribution`. The app goes on billing such a customer as its operator service account, the identity that its back end authenticates as, until one of two things happens:

- The museum's connection ends.
- The app turns off operator-only authentication, after which only customers' own access tokens can bill.

These museums have no token of their own, so the team leaves operator-only authentication on until each has approved again with `billing:attribution offline_access`. That approval needs both scopes enabled on the app and a default workspace.